An answer about enterprise data that links back to its cited Databricks sources, and that is grounded in the Genie ontology, begins as a plain-language question from Claude. Between the question and the answer, Genie looks through structured and unstructured enterprise data and produces SQL itself. This flow, including the deep links in the reply, is what the Databricks Genie connector on the Claude marketplace provides.